**A hold ends when the user writes**

A hold on a wait call (Claude's `wait` call left unanswered, in Claude API async tools on supporting models) stops when the user sends a message. Answer the call and put the user's text last in the same message, after any late results from async calls. If a call stays running, Anthropic recommends ending the answer's `content` with a space and then:

```text
If a message from the user follows that you have not answered and it needs a tool call, make that call now. Otherwise write your reply in a response with no call, even if you can only say that the work is still running. Do not call wait in that response.
```